**I assumed the last directory I add overrides earlier ones. Two outside folders, both with a `lint` skill. Does `/lint` run the one I added most recently?**

It works the other way around. When two directories added from outside the project contain a skill with the same name, Claude Code runs the one from the directory added first, following the order of your `--add-dir` flags or `/add-dir` commands. Here `/lint` runs the skill from the earlier directory.

The later directory's skill remains available under a prefixed name, `/<prefix>:lint`, and the `/` menu shows it under that name. Prefixed names for added directories require Claude Code v2.1.309 or later. To give a particular directory's skill the plain name, add that directory first.